A tooling engineer has taught the compatibility checker for Anthropic's Terraform provider to catch a new sort of breakage, and she wants to prove that it does and keep it from regressing.

`tfcompat`, in `tools/tfcompat` of anthropics/terraform-provider-anthropic, has its own tests:

```sh
go test ./...
```

This runs the mutation table in `tfcompattest/toy_test.go` against the small provider in `internal/toy`. Each row of the table is one change and the findings that change must produce. A row should be added for each new class of break that the tool catches, so she writes one for hers.

The tests take about a minute and need Terraform 1.15.0 or later. They skip if `terraform` is not on the `PATH`, so she confirms that they actually ran instead of being skipped.